A print-on-demand shop lists its network rules for Claude, sees that `uploads.example.com` is blocked, and marks the task finished. One detail is missing from the check: the sandbox that Claude works in runs on the shop's own machines.

The rule is a block entry in a Claude Tag Bundle, managed through the Claude Tag API, a beta limited to Claude Enterprise organizations. Allow and block entries act on requests that pass through Agent Proxy, the network layer of Claude Tag. They need Agent Proxy in order to work, and a self-hosted environment might bypass it. An entry appearing in the list therefore doesn't prove that it governs the shop's traffic. Before counting the host as blocked, the shop has to find out whether requests from its self-hosted environment actually go through Agent Proxy. The same caution holds for allow entries.